The `organization` target of the Set Plugin Installation Setting endpoint (`POST /v1/organizations/plugins/{plugin_id}/installation_settings/{target}` in the Claude Plugins API) writes a Plugin's organization-wide installation setting. The write has a side effect: the Plugin stops inheriting its marketplace's default. This happens even when the value written is the same as that default. The endpoint applies to organization-owned Plugins in Claude Enterprise organizations.